**Retrospective: three errors in an underfunded Claude API latency search**

A team compared speed changes for a document question-answering service on an eval, with a tight measuring budget. The service sends long inputs, so input tokens dominated the cost of every run. This review lists what went wrong and the correct procedure.

**Caching was left for later.** Every run was paid for uncached. On a small budget the first move is whatever makes subsequent runs cheaper, and for this workload that was caching. It belongs before the sweep of model, effort and thinking: time one representative request shape cold against cached, repeat, and fold caching into the baseline (the current setup) if it is kept. Because the search would be the one turning it on, the first pass should also carry one uncached baseline, so that caching is checked on the eval.

**Money went to combinations too early.** After the reserve for the final re-run is set aside, a budget that can't cover the plan follows a set sequence and stops where it is exhausted. Single-request, log and count measurements come first, led by caching. The quick first pass over model configurations follows, then the first full pass of those remaining, then their later passes. Changes measured alone on the eval come fifth, ranked by expected saving. Combinations, meaning sets of changes switched on together, are last.

**The baseline was removed from a pass to save money.** The side-by-side baseline is never dropped. The saving should come from a smaller slice of tasks.

The budget also could not reach a final re-run, and the report should have said so from the start. Its findings were directions with rough sizes, to be labeled as solid or as hints, each with the cost of settling it.